Yuki pastes the session ID from her browser's address bar into a log search and can't find her test session's lines. The QA engineer is sure that the session ran.

She is checking whether auto mode's server-side classifier review reaches a runner in a Claude Code self-hosted environment (public beta on Team and Enterprise plans), which needs v2.1.341 or later on the runner and in the session. To find the session's `auto mode server check` lines in the runner's log, she takes the ID from the session's claude.ai/code URL and replaces its `session_` prefix with `cse_`. A matching line looks like this:

```text
[runner:session] <session-id> auto mode server check, as the session reports it: on
```

If each matching line for her session ends in `on`, the session reports that the review reached it. The line's wording can change in any release.